A v2.0 Microsoft Entra token for a managed identity, as presented in Claude API Workload Identity Federation, carries the eight claims below. `iss` is the tenant-specific issuer. `sub` and `oid` hold the identity's object ID, `aud` the audience app registration's client ID, `tid` the tenant ID, and `azp` the identity's client ID.

```json
{
  "iss": "https://login.microsoftonline.com/<TENANT_ID>/v2.0",
  "sub": "9f8e7d6c-1a2b-3c4d-5e6f-...",
  "aud": "<APP_ID>",
  "oid": "9f8e7d6c-1a2b-3c4d-5e6f-...",
  "tid": "<TENANT_ID>",
  "azp": "<IDENTITY_CLIENT_ID>",
  "ver": "2.0",
  "exp": 1775527120
}
```